**Beyond the list of don'ts, what is actually expected of me at Code with Claude?**

The Code with Claude Code of Conduct sets four expectations for all participants. Treat everyone with respect and consideration, and refrain from discriminatory or otherwise inappropriate behavior and speech. Stay mindful of your surroundings and fellow participants, and alert conference staff if you notice a dangerous situation or if you or someone else is in distress. Comply with all requests from conference staff and venue personnel. Finally, respect the intellectual property and confidentiality designations of all sessions and materials.